**Proxy IP on the Claude allowlist: yes or no?**

Yes, if your traffic goes out through it. Proxies belong on the IP allowlist (a beta feature) along with data centers, CI systems, offices and VPNs, listed by their public addresses.

Take care when the proxy address is shared. The allowlist judges a request by its public IP address, so an attacker holding a leaked API key or a stolen sign-in could potentially use that credential by going through the same proxy. In a Claude Platform organization, you can reduce the exposure by setting a short key expiration or moving to Workload Identity Federation, which replaces keys with short-lived tokens. That is safer than allowlisting alone.